Addepar MCP, Addepar's connector on the Claude marketplace, helps users understand alternatives exposure from within Claude. The listing spells out four areas that this covers: capital calls, distributions, NAVs (net asset values) and unfunded commitments. Investment professionals ask about them in plain language, and the responses are grounded in their firm's Addepar data.